Founders building with Claude can meet in person or online through three types of gathering. Online content includes livestreams, ask-me-anything sessions (AMAs), and on-demand sessions to watch at any time. Founders themselves organize community meetups and demo nights. Anthropic's own team hosts hackathons, Builder Days, Founder Days, and Founder House. Anthropic lists all three types as the events of its early-stage founder program, Claude Startups.